# How Claude Code resolves a resume argument

A session in Claude Code is a saved conversation tied to a project directory. The CLI can return to one by its session ID or by its name, and these two handles are searched over different ranges.

## By session ID

`claude --resume <session-id>` works from any directory. That makes the ID the handle to use for a session that began somewhere else, or one that was relocated with `/cd`. The lookup has two stages:

1. The current project directory and its git worktrees
2. Every other project on the machine

The second stage is strict. It succeeds only if exactly one other project has a transcript containing messages for that ID. When a transcript has been copied by hand so that a duplicate exists, Claude Code reports the session as not found instead of choosing one of the copies arbitrarily. An ID with no stored match produces this message:

```text
No conversation found with session ID: <session-id>
```

## By name

A name has a narrower reach: the current repository and its worktrees. From a shell the command is `claude --resume <name>`, and inside a running session it is `/resume <name>`. Each form looks for an exact match and opens it directly, including when the session belongs to a different worktree than the current one.

The two forms differ when the name is ambiguous. The shell form opens the session picker, an interactive list of saved sessions, with the name already entered as a search term. The in-session form reports an error, and running `/resume` with no argument is then the way to reach the picker.